The HistoPLUS agent, currently powered by the Owkin connector for Claude, works on H&E slides from the TCGA database. Owkin's marketplace listing names three things that researchers can do with it. They can quantify distinct cell types, they can analyze complex spatial tumor microenvironments, and they can validate hypotheses through cohort-level survival analysis.